**OAuth (pre-registered app): values to have ready**

**OAuth (pre-registered app)** is an authentication option for Claude for Government connectors, which link Claude to an external service's MCP server. Each member signs in through an app that was registered in advance with the server's sign-in provider. The tenant administrator or organization owner who sets it up needs that app's client ID. If the app is a single-tenant Microsoft Entra app, two more values are required: the app's tenant ID and its scope.